`artifact_publishing_enabled` is a Boolean in the effective organization settings of Anthropic's Compliance API (`GET /v1/compliance/organizations/{organization_id}/settings`). Its admin setting is "Artifacts", and it tells whether members can create, edit and share Claude artifacts. When it is false, some existing artifacts and links still work. The related `artifact_external_sharing_enabled`, labeled "External sharing", tells whether members can share artifacts by public link. When that one is false, an admin can still allow a public link for a single artifact.